Admin API keys (`sk-ant-admin...`), the usual credential for managing an Anthropic organization, work on neither Claude Platform on AWS nor Claude Models on Google Cloud (Anthropic managed). On AWS, OAuth tokens are not accepted either: requests travel through Amazon's gateway and are signed with the user's AWS credentials. On Google Cloud, the usage and cost endpoints are called with Google Cloud credentials.